`provider_config` is the object in a Claude API Create External Key request (`POST /v1/organizations/external_keys`) that identifies the KMS provider and key. For an AWS KMS key it holds `type`, set to `"aws"`, and `kms_arn`, the key's full ARN. The field `user_profile_id`, which binds the key to one of your customers' user profiles, is not part of that object and sits beside it at the top level of the body.

```json
{
  "provider_config": {
    "kms_arn": "arn:aws:kms:us-east-1:111122223333:key/abcd1234-5678-90ab-cdef-000011112222",
    "type": "aws"
  },
  "user_profile_id": "uprof_01SDCCSbTxrXDpWc1phhtcfK"
}
```